Effort is the only request parameter that controls how much Claude Sonnet 5.6 thinks, and its default on this model is `medium`. That is a drop from `high`, the default on Claude Sonnet 5.5 and Claude Sonnet 5. In the Python SDK, a Messages API request sets the value through `output_config`, here to `high`:

```python
client = anthropic.Anthropic()

response = client.messages.create(
    model="claude-sonnet-5-6",
    max_tokens=4096,
    messages=[{"role": "user", "content": "Compare two caching strategies"}],
    output_config={"effort": "high"},
)
```